Priya, a platform engineer at a logistics firm, wants her deployment pipeline to get Anthropic access tokens without letting in every login her identity provider issues. Her first draft checks only the token's intended recipient, and she wonders whether that is enough.

It is not. In the Anthropic Terraform provider (public beta), the `anthropic_federation_rule` resource binds an external OIDC identity to Anthropic, and its `match` block lists the conditions the verified JWT must satisfy. The block has four optional attributes: `audience` (String), `claims` (Map of String), `condition` (String) and `subject_prefix` (String). Each is optional individually, but at least one of `subject_prefix`, `claims` or `condition` is required. A wildcard-only `subject_prefix` such as `*` does not count, and `audience` alone is not sufficient. Priya adds a claim check:

```terraform
match = {
  claims = {
    repository_id = "123456789"
  }
}
```